# Code review: a `curl` smoke test for an MCP tunnel in Claude Enterprise

A pull request adds this step to the pipeline that deploys a Claude Enterprise MCP tunnel stack, the containers that link a private Model Context Protocol (MCP) server to claude.ai:

```bash
curl https://docs.abc123.tunnel.anthropic.com/mcp
```

In that URL, `abc123.tunnel.anthropic.com` is the tunnel domain, `docs` is the name of the route to the MCP server, and `/mcp` is the server's path.

**Comment 1, blocking: remove this step.** Requests to a tunnel domain can come from Claude and from nothing else, so `curl` in our pipeline can't show whether the tunnel is healthy. Pasting the URL into a browser has the same flaw. The check has to originate from Claude.

**Comment 2: use the test that belongs to the setup.** The stack is deployed in one of two ways: Helm on Kubernetes, or Docker Compose on a Linux host. Both procedures include testing a tool call. This repository deploys to a Kubernetes cluster, so the Helm procedure applies. Replace the `curl` line with a release checklist item: once an Owner has added the connector under **Organization settings > Connectors**, someone tests a tool call from Claude.

**Comment 3: check the direction that our network controls.** The `curl` step treats the tunnel like an ordinary endpoint that anyone can call. What the stack needs from our side is outbound connectivity: `tunnel-client` dials out to Anthropic using a connect token and remains connected. Add a checklist item confirming that the cluster's network allows the stack's outbound connections before the install begins.

**Status:** changes requested.